**Q: Input limits or output limits: which one is mandatory for a non-promptable Claude offering?**

Neither one is singled out. For an offering on Claude Platform to be non-promptable, your product must restrict what end customers can send (their input), what they can see (the output), or both.

Limits on instructions include writing every instruction yourself and protecting against instructions hidden in files, transcripts, and web pages. Limits on output include returning your own data through structured outputs, or answering only from your own content and checking each reply with citations before display.

Whichever side you restrict, the product has to enforce the limit. A system prompt helps but doesn't qualify alone.